**Four misconceptions about the Claude Enterprise Plugins API**

The Plugins API serves Claude Enterprise organizations through an Enterprise Admin API key. It is unavailable to Claude Console organizations and to organizations with HIPAA readiness enabled.

*"A script can set up a new marketplace."* Creating a marketplace, connecting it to a repository and deleting it are all done in claude.ai. The API reads marketplaces and sets an organization marketplace's default installation setting.

*"An administrator can revoke a member's share with a request."* Shares, the grants a member makes on their own plugin, are read-only here. `GET /v1/organizations/plugins/{plugin_id}/shares` lists them with the `read:plugins` scope. An unshared member-owned plugin yields an empty list. An organization-owned plugin yields `404`, as shares exist only on member-owned plugins.

*"Everyone on the share list can use the plugin."* A share names all members (`organization`), a group (`rbac_group`) or one person (`organization_member`). It takes effect only while the organization has that kind of sharing turned on in claude.ai, so a listed share may grant nothing at the moment.

*"Setting a plugin to the same value as its marketplace default restores inheritance."* Setting the `organization` target stops inheritance even when the values match. To restore it, remove the plugin's own setting with the `write:plugins` scope:

`DELETE /v1/organizations/plugins/{plugin_id}/installation_settings/organization`

Afterward `organization_installation_preference_inherited` is `true`, the plugin tracks later changes to the marketplace default, and settings for individual groups are untouched. Sending this request for a plugin that already inherits returns `404`.